**Finding out when a stored claude.ai sign-in ends**

A person who runs `claude -p` with text output gets 10 days of notice before a stored claude.ai sign-in runs out, in the form of a single warning line written to stderr. This arrived with Claude Code 2.1.318 on November 4, 2026. For the end date itself, that version offered two places to look. A script that reads JSON results from `claude -p` finds it under `credential_expires_at`, while the `claude auth status` command gives it under a different name, `loginExpiresAt`.